Every bug report at a subscription app travels from the support inbox to the developers' backlog, and the head of support watches customers wait while the backlog grows. He asks whether his own people could handle some of it.

At Gumroad, an e-commerce platform for digital creators, support staff do so with Claude. Founder and CEO Sahil Lavingia said in Anthropic's case study: "Our customer support team uses Claude to triage and often fix issues, reducing the load on our engineering team." Triage means sorting incoming issues to decide how each should be handled. Lavingia's word is "often," so his claim is not that support fixes every issue. The case study says the arrangement lets Gumroad's support staff take on tasks that previously required engineering intervention.